Entering a session with the Zoom Video SDK for Web takes a topic, a token and a user name, with a password and a timeout as optional extras, all passed to `join`. Initializing the SDK takes a language, the dependent assets and optional options, passed to `init`. Leaving or ending the session uses `leave`, whose `end` argument is optional. Those three calls return an `ExecutedResult`, and event callbacks are added with `on` and removed with `off`. All five are lifecycle methods of `VideoClient`.

```typescript
client.init(language, dependentAssets, options);
client.join(topic, token, userName, password, timeout);
client.on(event, callback);
client.off(event, callback);
client.leave(end);
```